Lena maintains a small documentation site. She told Claude Code to fix some broken links and push the fix, and the commit landed on the repository's default branch without any question appearing on her screen. She wonders whether something is misconfigured.

Nothing is. In Claude Code's auto mode, where a classifier reviews tool calls in place of routine permission prompts, Claude can by default push to the repository she's working in, including its default branch, without a prompt. It can also open pull requests there when her task asks for one. Some pushes and pull requests are blocked, such as a push that contains a secret or a pull request to another repository.

If Lena prefers to be asked first, she can add `Bash(git push *)` and `Bash(gh pr create *)` to `permissions.ask` in her settings. Those rules match only commands that begin with those words.